**Should advisor caching always be on?**

*I treat prompt caching as free money and enable it everywhere. Any reason to skip the `caching` field on the advisor tool?*

Yes, on short conversations it loses money. The `caching` field on the Claude API's beta advisor tool caches the advisor model's transcript between calls, and the writes have a cost. If the executor model consults the advisor two times or fewer in a conversation, the write expense outweighs what the reads save. Break-even sits at roughly three advisor calls, and the benefit grows beyond that.

Turn it on for long agent loops and leave it off for short tasks. Counting `advisor_message` entries in `usage.iterations` over a conversation shows which group your workload is in.